The `/v1/organizations/cost_report` endpoint is the Cost API, one half of the legacy Usage and Cost API on Claude Platform, which is supported for Claude Console organizations. It returns an organization's costs broken down at the service level, and it tracks three cost types: token usage, web search and code execution. Every amount is in USD. The values arrive as decimal strings in the lowest currency unit, which means cents, so a client must not read them as whole dollars.